**From a working agent loop to real users on Claude Managed Agents**

An agent that does useful work against a fixture still lacks several things that production demands. It has to reach SaaS APIs, keep each user's tokens apart, wait on human reviewers without an open HTTP connection, clean up what the workspace accumulates, and, where compliance requires it, run model requests in a specific region. The Claude Cookbook's Managed Agents production tutorial of April 8, 2026 matched these needs, in order, to Model Context Protocol (MCP) toolsets, vaults, webhooks, resource lifecycle verbs, and `inference_geo` pinning.